**Is `undo_edit` still part of the text editor tool?**

*I'm porting a file-editing handler to Claude 4. I assume I still need my `undo_edit` branch, since that's one of the text editor tool's commands?*

That command is gone in the Claude 4 release. Version `text_editor_20250429`, released April 29, 2025 as the text editor tool for Claude 4, removed `undo_edit`. All other capabilities stayed, so your handler still needs `view`, `create`, `str_replace` and `insert`.

The same release updated the tool's name to reflect its `str_replace`-based architecture. The later `text_editor_20250728` has no `undo_edit` either, as it differs only in some fixes and an optional `max_characters` parameter. In Messages API requests with that version, the tool is named `str_replace_based_edit_tool`.